**Q: We run our own OpenTelemetry collector. How do we get Claude Desktop activity into it, and does a copy go anywhere else?**

An administrator points Claude Desktop at your collector by filling in the **Telemetry endpoint** setting on the Config page of Claude for Government. Once that is set, Claude Desktop exports telemetry to that OpenTelemetry collector. The export has a single destination: the endpoint you configured, with nothing from it going elsewhere. Prompt, response, and tool content are a separate choice, controlled by **Telemetry content capture** on the same page, which has no categories selected by default.